**Refused requests in linked billing: cost and logging**

Linked billing is a beta feature of Claude Platform OAuth that lets an app bill Claude API requests to a customer's linked Claude organization. A refused request under linked billing costs nothing when the Claude API rejects it before Claude starts a reply: neither your organization nor the customer is billed. For each refusal, log two things, the whole `error.message` and the request ID. The ID is in the `request-id` header on `/v1/messages` and usually in `x-request-id` on `/v1/chat/completions`.